ConfigMaps and Secrets are the two configuration stores described by the example Kubernetes Operations skill in the enterprise-devops sample plugin (plugin-dev, anthropics/claude-plugins-official). ConfigMaps hold non-sensitive configuration: environment-specific settings, application configuration files and feature flags. Secrets hold sensitive data: API keys and tokens, database credentials and TLS certificates. For production the skill advises external secret management such as Vault or AWS Secrets Manager. It also says never to commit secrets to git, to rotate them regularly and to limit access to them with RBAC.